Before approving a new add-on for her platform team, engineering manager Priya asks two questions of anything that connects an AI agent to a database: how many separate operations does it expose, and how many of them can write?

For the RavenDB plugin in the Claude marketplace, the numbers are 21 and zero. The plugin is a local MCP diagnostics server for RavenDB, and its listing says that it provides 21 tools, all of them read-only. Across those 21 tools, an agent pointed at a cluster can inspect cluster, database, index, task, storage, and performance state, along with logs, support packages, and read-only data. Priya can therefore record in her review that the entire toolset is for inspection, and that no tool among the 21 falls outside the read-only description.